**Q: I own our Team org, and a member says she downloaded her Claude memory as files. I have no such option. Why?**

On Team and Enterprise plans, owners don't see it. The option downloads Claude memory as a .zip of Markdown files: in the new memory experience, go to Settings > Your Claude on the web or Claude Desktop and select "Export" next to Export memory. It doesn't appear if memory is off or data export is blocked. On Team and Enterprise plans, users see it only if "Allow members to export their own data" is on for their organization, which explains why your member has it while you, as owner, don't.